**Seeing which sessions a deployment created**

A developer who wants only the Managed Agents (beta) sessions that one deployment created can have the Claude API do the filtering. The request goes to `GET /v1/sessions`, known as List Sessions, and carries the deployment's ID as a string in the query. The parameter for this is `deployment_id`, and it is optional like the endpoint's other filters.

```
GET /v1/sessions?deployment_id=<deployment ID>
```